**Is there a size cap on deleting projects via the Compliance API? Our biggest one, in the new projects experience, always comes back 409.**

There is: `DELETE /v1/compliance/apps/projects/{project_id}` refuses a project in the new projects experience that has more than 5,000 sessions. Size is one of three causes of that 409 Conflict. The others are a chat connected to the owner's computer, and a session the endpoint cannot delete, such as a thread connected to the owner's computer or a thread session that another user owns or started.

The refused request deletes nothing, although sessions that an earlier request for the project removed stay deleted. Resending gives the same response for as long as the cause remains, so automatic retries won't get it through.